If short replies succeed but long ones fail on a self-hosted Claude Managed Agents server, first establish whether replies stream. When they do, the fix lies in the model gateway, where buffering should be switched off. Some gateways may not allow that change, and the fallback in that case is to disable streaming on the server using the `gateway` provider's `streaming` setting.